**Catching a reply that misses the required format**

Before moving her hotel's guest-request tool from Claude Opus 5 to a newer model, Elin wants to know how her code would notice a reply that doesn't match the fields she specified.

The tool relies on structured outputs, the Claude API feature that takes a JSON schema in `output_config`. With Claude Opus 5, a finished reply follows the schema. On models later than Claude 5.5, the reply might not follow it. The response's `stop_reason`, which tells why Claude stopped, reports this case as `schema_enforcement_failed`.

On seeing that value, Elin's app has two choices: try the request again once, or have a person handle it. She picks a single retry, and if the second `stop_reason` is anything other than `end_turn`, the guest's message goes to the front desk. The JSON is used only after `end_turn`, which means that Claude finished.